**Virtualenv and conda environments with Claude Code**

A virtualenv or conda environment should be activated before you launch Claude Code, so that the commands Claude runs with the Bash tool use it.

```bash
source .venv/bin/activate
# then launch Claude Code
```

Timing matters because the Bash tool's commands don't share a shell process. Only the working directory and the setup from your shell startup file can persist between them, and a variable exported in one command is gone in the next.